**I'm new to this. If I hook AgentMail up to Claude, can the agent only send fresh emails, or can it also answer one or pass it along to someone else?**

It can do all three. AgentMail is a connector that gives AI agents their own email inboxes, and it has five tools for working with messages. A new email goes out with `send_message`. An answer to an existing message uses `reply_to_message`, and passing a message on to someone else uses `forward_message`. The remaining two deal with messages that already exist: `list_messages` lists them and `update_message` updates one. These are the message operations that AgentMail exposes over MCP: send, reply, forward, list and update.